**Q: A couple of MUSTs in my MCP proposal can't be tested. I assumed every exclusion needs a GitHub issue filed. Is that right?**

Only one of the two kinds calls for an issue. SEP-2484, the MCP proposal created 2026-03-27, distinguishes them in the traceability file that maps requirements to conformance checks. A framework gap is behavior that is observable but that the conformance framework can't express yet, and it should link a tracking `issue`. A requirement that is not protocol-observable, such as client rendering or implementation internals, needs just the `excluded` reason. The first row below is a framework gap, and the second is not protocol-observable:

```yaml
  - text: "MUST retry on 503"
    excluded: "Requires fault injection; not currently supported by framework"
    issue: https://github.com/modelcontextprotocol/conformance/issues/N
  - text: "MUST be rendered in a monospace font"
    excluded: "Client rendering; not observable at the protocol level"
```